**Design note: tool handling for a Python support agent on the Claude API**

*Goal.* A support agent written with the Anthropic Python SDK looks up orders, files tickets and recalls earlier dealings with a customer.

*Tool loop.* We will use the SDK's tool helpers instead of a hand-written loop. They launched in beta on September 17, 2025 for the Python and TypeScript SDKs. They simplify creating and executing tools, supply type-safe input validation, and include a tool runner that automates tool handling within a conversation.

*Tool inputs.* The ticket tool needs arguments that match its schema. Strict tool use, one of the two forms of Claude's structured outputs, provides validated tool inputs with guaranteed schema conformance. The other form, JSON outputs, is for structured data responses, and we will use it for the end-of-chat summary record. The two validation features sit in different places: tool helpers belong to the SDK, and strict tool use is part of structured outputs.

*Long chats.* Order lookups add tool results turn after turn. Context editing, released in beta on September 29, 2025, manages conversation context automatically by clearing older tool calls and results when token limits come near. If the agent uses thinking, the `clear_thinking_20251015` option added on October 28, 2025 clears thinking blocks.

*Returning customers.* Clearing context does not preserve anything for the next chat. For that purpose we will add the memory tool, through which Claude stores information and consults it across conversations. It began as a beta on September 29, 2025, and the beta header requirement was dropped on February 17, 2026.